A managed-services consultant wrote a script that resets add-on install rules for one client, and she wants to reuse it for two more. One builds apps through a Claude Console account. The other is on Claude Enterprise and has HIPAA readiness enabled.

The script can't serve either of them. It calls Remove Plugin Installation Setting (`DELETE /v1/organizations/plugins/{plugin_id}/installation_settings/{target}`), which removes an organization-owned Plugin's own installation setting and belongs to the Claude Plugins API. The Plugins API is available to Claude Enterprise organizations only. It is not available to Claude Platform (Claude Console) organizations, which rules out the first client. It is also not available to organizations with HIPAA readiness enabled, which rules out the second.

Before offering the script again, she should confirm that the client is a Claude Enterprise organization without HIPAA readiness enabled.